**Archive Federation Rule clears workspace targeting**

Archive Federation Rule in the Claude API does more than stop token exchange through a federation rule. It also clears the rule's workspace targeting. Two fields on the `FederationRule` object are emptied by the archive: `workspace_id`, the legacy workspace binding, and `workspace_ids`, the array of workspaces through which a rule can be enabled. The change happens as part of the call to `POST /v1/organizations/federation_rules/{federation_rule_id}/archive`.